`deepeval-tracing` belongs to the DeepEval plugin in the Claude marketplace. This skill instruments an AI application with DeepEval's native tracing, and the stated purpose is to make the application's behavior visible in Confident AI. According to the listing, it should trigger when the user wants to add DeepEval tracing or `@observe` to an application such as an LLM app, an agent or a RAG pipeline.